"We're already doing this" triage is an edge case in the use-case-triage skill of the ai-governance-legal plugin, in Anthropic's claude-for-legal repository. It covers requests where the AI use case is already deployed. Claude is instructed to say plainly that this is retroactive triage and, before classifying from scratch, to search the company's use case registry for an existing entry covering the deployed version. The scripted wording includes: "If this is already running without an assessment, that's a gap to document, not to wave through."